To see lab results summarized by category at a glance, a Function member can bring them into Claude. The same setup helps the member find the health areas that may need more attention and supplies nutrition plans that take the lab results into account. These abilities come from the Function Health connector, which is offered in the United States to users on Claude Pro, Max, and Ultra.